A group-to-seat-tier mapping in Claude for Government puts the members of a directory group on a seat tier, the named access level that sets their Claude models and usage limits. An organization owner creates one on the Group mappings page by choosing a group and a tier and clicking **Add**. The move covers existing users too. Each group can be mapped to at most one tier. To give a group a different tier, the owner clicks **Remove** on its mapping and adds a new one.